Guessing has eaten an hour at a board-game rules assistant startup. The founder's Java program, which links the company's Google Cloud bucket to Claude, catches the failure, prints "rejected," and discards everything else.

The useful detail is in what it throws away. The program calls the Admin API to set up customer-owned storage, the Enterprise Frontier Safeguards (EFS) beta feature that keeps Sealed Safety Data in the customer's own bucket. When the API refuses such a request, the Anthropic Java SDK fails with an error whose text contains the whole response body. Logging that text lets her find `error.details.error_code`.

The Python, TypeScript, C#, Go, PHP, and Ruby SDKs work the same way, and the `ant` CLI prints the full body. Rust is the exception: the error's text lacks the body, so a program calls `error_code()` on the API error instead.